Sexualized clothing, uniforms and costumes are ruled out for Anthropic's organizers and staff at Code with Claude 2026, who also will not create a sexualized environment in any other way and whose standard is the same as every other participant's. Sponsors face a parallel rule: at any booth, session or event associated with the conference, neither they nor their staff may use sexualized images, activities or material. Both obligations are written into the Code with Claude Code of Conduct.